Anthropic Human Review, when it is on for a Claude workspace on Anthropic-managed storage, allows a small, specialized team at Anthropic to review what automated safety monitoring finds. Automated safety monitoring is the set of systems that look for patterns of misuse across many requests. For a workspace on Enterprise Frontier Safeguards (EFS), the beta offering that writes safety data to storage you own, Anthropic Human Review is always off.